**I typed `/claude-security` and the menu is complaining about Python. I do have Python installed, so why the warning?**

Having some Python on the machine isn't enough. The Claude Security plugin for Claude Code needs version 3.9 or later, reachable as `python3` on your `PATH`, the list of directories searched for commands. The wording of the warning tells you which problem you have. If the plugin finds no `python3` at all, the `/claude-security` menu says Claude Security won't work until one is installed. If the first `python3` on `PATH` is older than 3.9, the warning names the version it found. Check yours with `python3 --version`.